**What inputs do I have to supply when removing a service account from a workspace with the Claude API?**

The Remove Workspace From Service Account endpoint takes two path parameters, both strings:

- `service_account_id` is the ID of the service account.
- `workspace_id` is the ID of the workspace.

They go into the URL in that order:

```
DELETE /v1/organizations/service_accounts/{service_account_id}/workspaces/{workspace_id}
```

The endpoint also accepts an `anthropic-version` header, which is an optional string, for example `anthropic-version: 2026-10-21`. Apart from those inputs, the request must be authenticated with an OAuth access token that has the `org:admin` scope. Admin API keys are not accepted.